A city parking office issues permits from a decades-old desktop program, and its developer has been scripting mouse positions by hand. She wants Claude to look at the screen and act instead. The computer use tool gives Claude screenshots plus mouse and keyboard control, and the Claude Python and TypeScript SDKs wrap it in a beta class, `BetaAbstractComputerToolset20260801`.

She writes a driver, the code that operates the desktop, as a subclass with one method per tool she supports, such as `screenshot` or `left_click`. The toolset has 17 tools, and she does not have to write all of them. Any tool without an implementation is sent to the API as disabled.

```python
from anthropic.tools.computer import BetaAbstractComputerToolset20260801

class PermitDesktop(BetaAbstractComputerToolset20260801):
    def screenshot(self, context, input): ...
    def left_click(self, context, input): ...
```

With these two methods filled in, the other 15 tools go out disabled.